**Does pausing an agent only block new sessions?**
*That's how I read it, so I assumed open chats on our self-hosted Claude Managed Agents server keep working and my C# client needs no changes.*

Pausing reaches further than that. While an agent is paused on a self-hosted Claude Managed Agents server, new sessions return a `400` error, and so do messages and tool confirmations. Open sessions also report differently: their `status` field, spelled `Status` in C# and Go, is an object instead of a string. Your C# code should handle both forms of `Status` and expect `400` errors on messages and approvals for as long as the agent remains paused.